**Q: So Michael Carpenter started the Feature Factory to find out whether AI could write Twilio code at all?**

No, he treated that as settled. In Anthropic's customer Q&A, the Twilio Director of Product said his starting question wasn't "can AI help?" because "Everyone knows AI can help write code."

The question behind the Feature Factory, the self-learning development system he built with Claude Code, was a different one: "how do you structure AI collaboration to produce work you'd actually ship?" He ruled out prototypes as the goal. What he wanted was production-ready serverless functions with test coverage, error handling and documentation. He came to the problem knowing Twilio's platform deeply, since he spends his days helping customers build on its APIs.